**I just finished wiring up resource reading in the Claude Academy MCP example app and it runs without errors. How can I tell that it's really working?**

Test it from the application's input. Type "@" followed by a resource name, such as "@report.pdf". If the implementation works, an autocomplete list of available resources appears. Resources are the data that the MCP (Model Context Protocol) server exposes for use in prompts, and in this example they are documents.

Next, select one of the entries. Selecting it includes that resource's contents directly in your prompt, so Claude receives the document text immediately, without making an additional tool call. Seeing the list and getting the contents into the prompt are the two behaviors to confirm.